Besides a default configuration, the MCP toolset of a Managed Agents agent on Amazon Bedrock has a list of named configuration entries. The public-beta Anthropic Terraform provider exposes every entry with a policy for tool execution (`permission_policy`), a Boolean flag (`enabled`) and a String (`name`), all of them read-only. In the `anthropic_beta_bedrock_agent` data source, that list is the `configs` attribute under `tools.mcp_toolset`.

```text
tools.mcp_toolset.configs.name
tools.mcp_toolset.configs.enabled
tools.mcp_toolset.configs.permission_policy
```